**Calling Update Federation Issuer with curl**

Update Federation Issuer in the Claude API is called by POSTing a JSON body to the URL of the issuer, a registered external OIDC identity provider. The request below sends an empty body, since all parameters are optional. `$OAUTH_TOKEN` must hold an OAuth access token with the `org:admin` scope, because Admin API keys are not accepted.

```bash
curl https://api.anthropic.com/v1/organizations/federation_issuers/$FEDERATION_ISSUER_ID \
    -H 'Content-Type: application/json' \
    -H 'anthropic-version: 2026-10-21' \
    -H "Authorization: Bearer $OAUTH_TOKEN" \
    -d '{}'
```